**Organization configuration in MCP Enterprise-Managed Authorization clients**

Organization configuration is one of the requirements that the Enterprise-Managed Authorization extension places on a Model Context Protocol (MCP) client. The client must allow administrators to configure the endpoints of the enterprise identity provider (IdP), the system that authenticates employees and decides which MCP servers they can access. These endpoints are typically set through organization-level settings rather than through settings that each user manages.